A person in a Claude Enterprise organization may find that several Claude Tag actions are refused: switching Claude off or on, altering values like the model or instructions, detaching or attaching a Claude Tag Bundle (a grant of access to things such as repositories), adding or removing a channel in claude.ai's administrative settings, and disconnecting a Slack workspace in claude.ai. These five kinds of manual change, subject to listed exceptions, are what an organization blocks when it turns on Claude Tag read-only mode, a feature of the beta Claude Tag API.